A nightly job at a publishing house has an agent reformat manuscript files while the staff are asleep. One morning the developer finds the run waiting on a tool call, and her first idea is to approve everything automatically so that it never waits again.

The pause comes from the permission policy in Claude Managed Agents. Her TypeScript agent, created with `client.beta.agents.create`, has this in its `agent_toolset_20260401` entry:

```typescript
default_config: { enabled: true, permission_policy: { type: "auto" } },
```

Under the `auto` policy, a tool call can pause for approval. The application answers it from the event loop that reads the session's stream, so her loop needs to handle these pauses.

Her blanket approval is the wrong fix, because answering `allow` to every paused call is never appropriate. When nobody is watching the run, as with this overnight job, the loop should answer `deny`.